**Questions and answers: the sample Python server behind an MCP tunnel**

*What is the sample server for?* It gives a developer something to call while testing MCP tunnels on Claude Platform, a research preview feature with access requested at https://claude.com/form/mcp-tunnels. A tunnel lets Claude use a private MCP server that has no public port open.

*How is the server object created?* The Python script imports the class with `from mcp.server import MCPServer` and instantiates it as `mcp = MCPServer("hello-server")`.

*How is a tool declared?* A function is decorated with `@mcp.tool()`:

```python
@mcp.tool()
def hello(name: str = "world") -> str:
    """Say hello to someone."""
    return f"Hello, {name}!"
```

With no argument, the function returns `Hello, world!`.

*Which transport and port does it use?* The startup call sets them:

```python
mcp.run(transport="streamable-http", host="0.0.0.0", port=9000, stateless_http=True)
```

*Is the server part of the tunnel stack?* It runs alongside the stack. In the Docker Compose quickstart, the stack itself consists of two containers, `mcp-proxy` and `cloudflared`, and the sample is a separate service called `hello-mcp`.

*What URL does Claude use?* With everything running, the address is `https://echo.<your-tunnel-domain>/mcp`. If the Claude Console's **Connection** panel shows the domain `abcd1234.tunnel.anthropic.com`, the full URL is `https://echo.abcd1234.tunnel.anthropic.com/mcp`.

*Can this setup go to production as it is?* The Compose arrangement with manual credential provisioning is the fastest option for local testing. Production deployments are covered by the "Deploy with Helm" and "Deploy with Docker Compose" guides.